**Briefing: Audit and Review Tools in the Zscaler Plugin for Claude**

Auditing security configurations is one of the purposes stated on the Claude marketplace listing for the Zscaler plugin. The plugin's review tools look at three different subjects, each through a different Zscaler product.

**The external attack surface, through EASM.** EASM is Zscaler's attack surface product, and the `easm-review-attack-surface` skill uses it to review what the organization exposes externally. The skill lists organizations and retrieves findings, a category that takes in exposed services, vulnerabilities, and misconfigurations. It also checks for lookalike domains.

**SSL inspection rules, through ZIA.** ZIA is the internet access product. The `/audit-ssl` slash command audits its SSL inspection rules, listing them by action: `INSPECT`, `DO_NOT_INSPECT`, `DO_NOT_DECRYPT`, and `BLOCK`. Beyond the list, the command identifies bypasses and assesses risk.

**Installed software, through ZDX.** ZDX is the digital experience product, and its data supports an audit of the software on the organization's devices. With the `zdx-audit-software-inventory` skill, installed software can be listed, narrowed by location, department, or user, and examined down to specific version details. A slash command, `/audit-software`, addresses the same inventory; the listing describes it as using ZDX data for compliance and vulnerability assessment.

In short, EASM supplies the review of external exposure, ZIA supplies the rules for the SSL inspection audit, and ZDX supplies the data for the software audit.